**To get rid of a Claude Managed Agents session, I post some kind of event to it, right? That's how I interrupt one.**

No. Interrupting uses a `user.interrupt` event sent to the session's `/events` path, but deleting uses the HTTP `DELETE` method on the session's own URL, `https://api.anthropic.com/v1/sessions/$SESSION_ID`. With cURL, pass `-X DELETE` along with the common Managed Agents headers. Those headers include `anthropic-beta: managed-agents-2026-04-01`, because Managed Agents is a beta feature:

```bash
curl -X DELETE https://api.anthropic.com/v1/sessions/$SESSION_ID \
  -H "Content-Type: application/json" \
  -H "x-api-key: $ANTHROPIC_API_KEY" \
  -H "anthropic-version: 2026-10-21" \
  -H "anthropic-beta: managed-agents-2026-04-01"
```

The delete request has no body, and the session ID in the path identifies which session to remove.